While automating client setup for a sales-coaching app, a Python developer scrolls through autocomplete for a method that connects an Amazon Bedrock project to a client's Anthropic profile. Nothing turns up.

No such method exists. For Enterprise Frontier Safeguards (EFS), which keeps retained Claude prompts and responses in customer-controlled storage, the Anthropic SDK doesn't wrap the beta endpoint that links a project to a user profile (the end customer's identity at Anthropic). The SDK client can still send a custom request, using an Organization Admin's credential:

```python
client = anthropic.Anthropic()

profile_id = "uprof_011CZkZCu8hGbp5mYRQgUmz9"

link = client.post(
    f"/v1/user_profiles/{profile_id}/providers/aws/bedrock_workspaces",
    cast_to=object,
    body={
        "workspace_arn": "arn:aws:bedrock:us-east-1:123456789012:project/proj_abc123def456",
        "application_token": os.environ["APPLICATION_TOKEN"],
    },
    options={
        "headers": {"anthropic-beta": "user-profiles-bedrock-workspaces-2026-10-21"},
    },
)

print(link)
```

`workspace_arn` is the project's ARN as AWS returned it, and `APPLICATION_TOKEN` holds the project's fresh application token from AWS. The beta header travels in `options`.